Risk posture is a setting in the practice profile of the privacy-legal plugin, part of Anthropic's claude-for-legal repository. It takes one of three values, conservative, middle or aggressive, and it bears on processor obligations, cross-border transfers and retention. The plugin's `customize` skill gives a sample message for a move from middle to conservative: "I'll flag more activities for PIA escalation, recommend stricter SCC clauses, and be more conservative on retention." PIA stands for privacy impact assessment and SCC for standard contractual clauses.